**PagerDuty areas with a browse tool only**

Escalation policies, users, change events and activity are the four PagerDuty areas for which Claude gets a browse tool without a manage counterpart. Escalation policies are covered by `browse_escalation_policies`, users by `browse_users`, change events by `browse_change_events` and activity by `browse_activity`. No tool with a `manage_` prefix is listed for any of them. The tool list in question is that of the PagerDuty connector in the Claude marketplace, where the remaining seven areas each have both kinds of tool.